**`tunnel_domain` and `routes` working as a pair**

`tunnel_domain` and `routes` together decide where the proxy sends a request in MCP tunnels on Claude Platform (research preview). The proxy strips the `tunnel_domain` suffix from the incoming hostname, then looks up the remaining subdomain in `routes`. That dependency makes `tunnel_domain` required. `routes` is a flat map from subdomain to upstream URL, and it must not be written as a list.

```yaml
tunnel_domain: abcd1234.tunnel.anthropic.com
routes:
  echo: http://hello-mcp:9000
```